**Why acting on every review finding bloats the code**

Extra layers of abstraction and tests for impossible cases are what you end up with when you fix each item a reviewer raises. The cause is that any reviewer told to look for problems comes back with at least something to report. When you ask Claude Code for a review, for instance a subagent comparing a diff with your spec, limit the report to gaps that affect correctness and end the request with `skip style`. Don't remove those two words when you adapt the prompt:

```text
report gaps that affect correctness and skip style
```